When a git branch is deleted from the remote repository, the local copy can stay behind as a stale branch marked [gone]. Clearing out all such branches, together with the worktrees associated with them, is the job of the `clean_gone` command. It ships with the commit-commands plugin in Anthropic's GitHub repository anthropics/claude-plugins-official and is defined in `plugins/commit-commands/commands/clean_gone.md`.